**"Org default" and "Role default" in `/model`**

A Claude Code user who had not chosen a model could see "Org default" or "Role default" in `/model` beginning with version 2.1.196, released June 29, 2026. Those labels reflected a choice made by an admin in the org console. The feature behind them was support for organization default models.